Most of the answer to "can batches be sent with Anthropic Human Review off?" is yes: the Batch API works when Anthropic's team isn't reviewing automated safety findings. One group of organizations is excluded, even in workspaces now on Enterprise Frontier Safeguards. These organizations have two alternatives, which are submitting batches from a workspace with review on or switching to the Messages API. What excludes them is a Legacy Zero Data Retention (ZDR) arrangement.